**`autoMode.allow` for recurring approvals**

`autoMode.allow` is where you add a routine pattern in Claude Code so that you stop approving it one action at a time. It addresses a limit of auto mode, in which a classifier model reviews Claude's actions: an approval you give in conversation covers one destructive action. When Claude attempts the same action again later, the classifier can block it once more, unless you granted the approval as standing.